**Q: Checking my plan: one MCP gateway endpoint for everything, but evals and production each get their own identity. Does that match what Anthropic advises?**

It does. An MCP gateway puts one authenticated endpoint in front of the MCP servers through which an agent reaches your systems. In the week-one request list of Anthropic's article "Don't let infrastructure slow down your agent build," the ask is one endpoint for all systems, with a separate service identity and a separate route for evals and for production. Platform and security teams usually own the gateway. The article flags two sources of delay: designing authentication, and opening a network path to private systems.